**An inventory script flags a dependency in yellow**

A city bike-share operator audits its software dependencies each quarter. The audit marks the model behind the station-outage summarizer, Claude Sonnet 5, as "older generation," and the on-call engineer must record whether it still works, for how long, and what replaces it.

The three entries are:

- **Status:** Active (legacy). Claude Sonnet 5, released on June 30, 2026, is still available.
- **Retirement:** not sooner than June 30, 2027. This is the earliest possible date and not a scheduled shutdown day.
- **Successor:** Claude Sonnet 5.6, the current Sonnet model.

Calls to `claude-sonnet-5` can continue, so this is no emergency ticket. Anthropic does advise developers to consider migrating to Claude Sonnet 5.6 and provides a migration guide covering what changes when moving from Claude Sonnet 5, which makes a planned task the suitable outcome.